Remove Plugin Installation Setting, a beta endpoint in the Claude API, deletes an organization-owned Plugin's own installation setting. The setting it removes is the one for the whole organization or the one for a single RBAC Group. Installation settings are what say which members a Plugin is for. The call uses the `DELETE` method, with `{plugin_id}` and `{target}` in its path:

```
DELETE /v1/organizations/plugins/{plugin_id}/installation_settings/{target}
```